A QA automation engineer wants to give Anthropic's Computer Use Demo a new action to perform, and he needs to know what his class must look like to fit alongside the existing ones.

In this project such an addition is a tool, and the CONTRIBUTING.md for the demo in anthropics/claude-quickstarts says all tools must inherit from `BaseAnthropicTool` and implement the required methods. Creating a new tool involves five steps:

1. Inherit from `BaseAnthropicTool`.
2. Implement the `__call__` and `to_params` methods.
3. Use an appropriate result type: `ToolResult`, `CLIResult`, or `ToolFailure`.
4. Add comprehensive tests.
5. Document the parameters and return types.

The engineer's class is unfinished until the last two steps are done, so working code alone does not meet the guidelines. For the tests, he can look at `tests/tools/`, which holds examples of the existing test patterns.